An identity administrator at a university wants staff to reach Model Context Protocol (MCP) servers with their normal company login. She also wants tools to act for a specific user with narrowly limited permissions. Her custom glue code works, but she wants these needs heard by the people shaping MCP.

The MCP Enterprise Interest Group covers this under enterprise authentication and identity. It discusses enterprise-managed auth patterns: identity provider (IdP) integration through single sign-on (SSO), SAML and OIDC; token lifecycle management; On-Behalf-Of (OBO) token exchange flows; and fine-grained authorization with Rich Authorization Requests.

The group gathers these requirements to inform the Authorization Interest Group and related SEPs, the proposals for MCP specification changes. It does not propose auth protocol changes itself, so she should describe her requirements rather than submit a protocol design.